**We use an SDK tool runner that we installed a good while back. It'll respect a deny from auto mode on our Claude Managed Agents custom tools without any changes, won't it?**

Don't count on it. Anthropic warns that older tool runners and environment workers can run denied calls, so update before you use auto mode for custom tools. In auto mode, which was announced in beta on December 9, 2026, the server evaluates each custom tool call, and the result appears as `evaluated_permission` on the `agent.custom_tool_use` event. Because your app executes the tool, that value has to be checked first: run on `allow`, ask for approval on `ask`, skip on `deny`. The tool runners and environment workers in the latest SDKs make that check automatically.